Prompt caching multipliers on the Claude API set the price of cache writes and cache reads relative to a model's base input price: 1.25x for a 5-minute write, 2x for a 1-hour write, and 0.025x to 0.1x for a read depending on the model. They stack with other pricing modifiers. Two examples are the Batch API's 50 percent discount for asynchronous processing and the 1.1x data residency multiplier for US-only inference on Claude 4.6 and later models.